An engineer adapting Anthropic's teacher skills for his own school likes tidy folders. After a render, he sees extra files beside the four Word documents and considers adding a cleanup step that deletes whatever the teacher never opens.

The `k12-lesson-differentiation` skill in the `anthropics/k12-teacher-skills` repository says otherwise. On its Word path, Claude is told to render straight into `$OUTPUT_DIR`, the output folder, and to leave everything the script writes in place:

```bash
bash scripts/render_all.sh differentiation.json "$OUTPUT_DIR"
```

Besides the teacher plan and three worksheets in `.docx` form, the script writes `.html` and `differentiation.json` working files. The reason to keep them is revision: later turns re-render from the working files, even though the teacher only sees the Word documents. A cleanup step would remove what those later turns rely on.